**What does a TTL actually do for an MCP client?**

*I'm new to MCP and keep seeing "TTL" mentioned around tool lists. What's it for, and will it break what already works?*

TTL stands for time-to-live. In SEP-2549, the Model Context Protocol (MCP) proposal created 2026-04-09 that reached Final status, the TTL is how a server tells a client how long a response may be treated as fresh before fetching it again. With that hint, a client can cache feature lists, such as the result of `tools/list`, and lean less on notifications pushed by the server. As for breakage, the proposal describes the change as fully backward compatible. The current MCP specification, not the SEP, is authoritative for present requirements.